Why did a tool-calling loop on Claude Sonnet 5.6 produce no reasoning after one of its results? When the next tool call is obvious, Claude often makes it without thinking first. If the agent is hurrying past results that deserve a closer look, two fixes are available. One is an extra line in the system prompt requesting reflection, and the other is a higher effort setting. Both ask for more interleaved thinking, the feature that lets Claude reason between tool calls.